**Question:** Is this a permissions bug? Claude Console lists our linked orgs, but the Claude Enterprise parent above them is nowhere to be found, so I can't make an Admin API key for it.

**Answer:** Nothing is broken. A Claude Enterprise parent organization exists to centralize identity across all linked organizations. It carries no workloads and doesn't appear in Claude Console at all, which only ever shows the Claude Console organizations linked beneath the parent. If your goal is calling the Compliance API, there are two routes. The primary owner or an organization owner can create a Compliance Access Key in claude.ai for full access, or an organization admin can create a Console Admin API key in Claude Console for Activity Feed access.